**The large CLAUDE.md startup notice**

The large CLAUDE.md startup notice is a message that Claude Code shows at startup about large instruction files. Version 2.1.281 improved it to also count instruction files together. As a result, a setup made of many mid-sized files and @-imports is caught by the notice.